An IT manager at a regional bank keeps hearing that video calls "felt bad" last week, but she has no numbers to check and would like to see trouble while it is happening. The Zoom feature that fits is QSS, short for Quality of Service Subscription. The QSS monitoring use case in the partner-built Zoom plugin for Claude, kept in Anthropic's knowledge-work-plugins GitHub repository, describes QSS as providing near real-time QoS (quality of service) telemetry for Zoom Meetings, Webinars and Phone.

According to that use case, the telemetry lets IT teams do three things: monitor network quality, diagnose issues, and track performance at scale. Because QSS covers all three products, the manager's team can watch meetings, webinars and phone calls through the same subscription.